A birdsong-identification team can't agree on how to log in to the Claude API. One person experiments on a desktop, the test suite runs in CI, and the shipped product is an iOS app. They were about to reuse a single credential for all three.

Claude Platform matches the authentication method to where the code runs. On the desktop, the developer signs in with the CLI:

```
ant auth login
```

In CI, or on a server with an identity provider, the method is Workload Identity Federation. Code running anywhere else uses another method, such as App Attest for an iOS or macOS app, or a Developer API key. App Attest is therefore the option that matches their iOS app. Should the team later reach Claude through a cloud platform, they would use that platform's own credentials.